Marek's team at a logistics firm wrote its own routing layer by hand instead of adopting an agent framework. He wonders whether a migration tool could make sense of home-grown code, and where it would leave its working files.

The single-agent-loop skill in Anthropic's single agent loop kit is not tied to a framework. It reads whatever orchestration code is in the repository, meaning the code that routes work among subagents, so a custom router is something it can work from.

Its notes go in a folder named `single-loop/` inside the user's repository. That is separate from the skill itself, which Marek copies to `.claude/skills/single-agent-loop` in the same repository. To start, he opens Claude Code there and says `Run the single-agent-loop skill.` Afterwards he can look in `single-loop/` to read what it recorded.